**Form-filling calls that cannot be replayed empty**

A recruiting tool makes Claude return candidate notes in a fixed schema, then waits while a recruiter reviews them. The developer replays the call with no output allowance to keep the context cheap, and the Claude API refuses it.

That replay is a keep-alive request, which uses `max_tokens: 0` to refresh the 5-minute prompt cache of a request's repeated prefix. A `max_tokens: 0` request is rejected when it sets any of these:

- `thinking.type: "enabled"`
- structured outputs
- a forced tool choice

The tool's schema uses structured outputs, so the 1-hour cache duration, written at 2x the input price, is the option to buy instead. Thinking is not always a blocker: the default adaptive thinking on Claude Fable 5.1 and Claude Fable 5.2 works with `max_tokens: 0`.